A personal key in the Claude Console is an API key that acts as the user who created it. A service account key works the same way for a service account, acting as that account. In both cases the key carries the same permissions as the account behind it, so what the key may do matches what that user or service account may do.